**My understanding is that the Sumble plugin only finds people, and I'd have to leave Claude to keep lists of them. Correct?**

No. Sumble's Claude marketplace listing says you can build and manage account lists and contact lists without leaving your conversation in Claude. Finding people is one part of what it describes: you can look for decision-makers by job function and by seniority, and enrich contacts with email addresses, which means adding an address to a contact's details. The listing names one more capability that goes beyond people, which is tracking hiring signals from job postings.